An IT administrator at a medical billing company has been asked to write a short internal note about a claim-checking add-on that the collections staff want to use with Claude. Her question is simple: what exactly does it add, and under which names?

The add-on is Substrate Claim Status, a plugin in the Claude marketplace for checking healthcare claim status without leaving Claude. Its listing shows two tools:

```
claim_status
claim_status_get
```

Those are the two names for her note, `claim_status` and `claim_status_get`. For context, she can add the listing's description of the plugin as a whole: Substrate routes each inquiry to the appropriate payer, requests payer-specific matching information when needed, and returns concise normalized results for authorized revenue-cycle teams. Her note should also record that a Substrate account is required.